**Claude Code flags my model as unrecognized, and I'm not using any custom alias. Where should I look?**

Start with the `model` field in the `[claude-code:unrecognized_model]` line, which shows the string exactly as configured. Without a deliberate alias, there are two cases to check.

If the ID names a model newer than your installed Claude Code version, update:

```bash
claude update
```

If the ID is a typo, correct it in whichever place holds it, either one of the places where you can set a model or an alias variable. Check the `query_source` field too, which names the request path that used the model. When its value starts with `agent:`, a subagent made the request, so fix the typo where you set that subagent's model.